**Why the audit scope or framework belongs in the prompt**

Audit documents can only be categorized against something, and that reference is the audit scope or the control framework, for example SOC 2 covering security, availability, and confidentiality. Once a prompt states it, the sorting into categories, the matching file renames, and the flagging of documentation gaps can all proceed while the user turns to other work. Supplying the scope or framework is therefore required context for an audit-prep task in Claude Cowork in the Claude desktop app.